Typed objects go in and typed objects come out when a .NET program calls the Claude API through the Anthropic C# SDK. You describe the request by populating a `Params` class, hand that object to the matching method on the client, and the SDK deserializes the reply into a C# instance. For messages, the request class is `MessageCreateParams`, the method is `client.Messages.Create`, and what comes back is a `Task<Message>`.

```csharp
using System;
using Anthropic;
using Anthropic.Models.Messages;

AnthropicClient client = new();

MessageCreateParams request = new()
{
    MaxTokens = 1024,
    Messages = [new UserMessageParam { Content = "Explain async in C#" }],
    Model = Model.ClaudeOpus5_6,
};

var reply = await client.Messages.Create(request);
Console.WriteLine(reply);
```